**Can I detect a conversation reset from the message stream?**

*I'm tracking cost in the Claude Agent SDK with streaming input, and the totals restart after `/clear`. Is there a signal for that? My Python app never seems to receive one.*

There is. At each reset (triggered by `/clear`, `/reset`, or `/new`), the TypeScript SDK emits an `SDKConversationResetMessage`, and the Python SDK emits a `ConversationResetMessage`. Watching for it tells you when the running cost totals started over. Check your installed Python version, though: before Python SDK v0.2.137, the iterator dropped that message, so it never reached application code. On those older versions, count resets yourself by tracking the `/clear` turns your app sends.